Effort and adaptive thinking both had specific behavior on Claude Opus 4.8 when the model launched on May 28, 2026. The effort parameter defaulted to `high` on every surface, Claude Code and the Messages API among them. When adaptive thinking was enabled, Claude Opus 4.8 started reasoning only on turns that needed it. Compared with Claude Opus 4.7 at the same effort level, this reduced wasted thinking tokens.